Connection failures and HTTP error responses (4xx or 5xx) from the Claude API share one error family in Ruby. For either situation, what the Anthropic Ruby SDK raises is a subclass of `Anthropic::Errors::APIError`. The example rescues `Anthropic::Errors::APIConnectionError` first, which also catches its subclass `APITimeoutError`, and logs `cause`, the underlying exception explaining the failure or timeout.

```ruby
anthropic = Anthropic::Client.new

begin
  anthropic.messages.create(
    max_tokens: 1024,
    messages: [{role: "user", content: "Summarize Hamlet."}],
    model: Anthropic::Model::CLAUDE_OPUS_5_6
  )
rescue Anthropic::Errors::APIConnectionError => e
  warn "Connection problem: #{e.cause}"
rescue Anthropic::Errors::APIError => e
  warn "API error: #{e.class}"
end
```